**Answering open tool calls before asking Claude to continue**

An unfinished turn can hold tool calls that have no answer yet. Before you add a `user` message to carry on without a token, each of those calls needs a reply, with skipped calls as the exception, and the replies open the message. If the turn ended in a refusal, leave the tools unexecuted and report errors as the results. In Claude Platform's Resumable Messages beta, the calls are `tool_use` blocks and the replies are `tool_result` blocks.